**Q: Same `messages`, byte for byte, but turn five goes to `claude-fable-5-1` instead of `claude-opus-5`. Prefix mismatch?**

No mismatch. Preserved thinking on the Claude API has a prefix check that tests whether the conversation before a replayed `thinking` block is unchanged. The request's `model` field sits outside the conversation record, so giving it a new value is not an edit, and a model switch by itself never fails the prefix check. The switch is handled by a different test, the model check, which runs first and asks whether the new model reads blocks from the one that wrote them. In your example it does: Claude Fable 5.1 reads thinking produced by Claude Opus 5. Going the other way, Claude Opus 5 cannot read Claude Fable 5.1's blocks, and as of 2026-09-03 they are dropped from that call.